A paralegal wants to clear out old conversations about one contract clause. She searches her recent chats for the clause number and plans to grab every result and delete them in one go.

The tool is "Select all" in Recents in Claude Desktop, and it calls for a second look. Version 20.10192.0 (2026-12-29) improved it for third-party (3P) deployments: after a search, it took fewer chats that only nearly matched. It could still take some, for example with a search for "§ 6" or "5 %". A clause search like hers is exactly such a case. She should run the search, press "Select all", check the list for chats that only nearly match, and delete once it holds only the ones she means to remove.